Accountability and transparency were Zoom's reasons for adding a new kind of Meeting SDK credential, according to the partner-built Zoom plugin's bot-authentication reference, part of its Meeting SDK skill in anthropics/knowledge-work-plugins. The aim was to make it clear that an SDK app, such as a bot, belongs to a specific person in the meeting. To do that, the credential ties the bot to a specific user who is present there. It is called the On-Behalf-Of token, or OBF token.